The allowlist and blocklist in the Claude in Chrome admin controls let Team and Enterprise owners decide which websites Claude can access. They apply in two places: the Claude in Chrome extension and the browser that Claude Cowork has built into the Claude Desktop app. The same list governs both, so the built-in browser has no separate list to maintain.